Anjali builds an internal tool for a design studio that turns weekly calls into written notes. She needs the text of what was said, and she cannot find a heading for it in the API's list of groups.

No tag in the inventory is named for transcripts. In the partner-built Zoom plugin's Meetings reference, part of Anthropic's anthropics/knowledge-work-plugins repository, these two Zoom Meetings API transcript endpoints appear under the Cloud Recording tag. They share one path:

```
GET    /meetings/{meetingId}/transcript
DELETE /meetings/{meetingId}/transcript
```

GET gets a meeting transcript, with operation ID `GetMeetingTranscript`. DELETE deletes a meeting or webinar transcript, with operation ID `DeleteMeetingTranscript`. Both IDs begin with a capital letter, unlike neighbours such as `recordingGet`. Anjali calls the GET endpoint on the base URL `https://api.zoom.us/v2`, filling in the meeting's ID.